**Setting up Claude API access for an Idira SWA workload. Should I just wildcard the SPIFFE ID in the rule to save effort later?**

Avoid that unless the ID requires it. A Workload Identity Federation rule determines which Idira Secure Workload Access (SWA) workloads get Claude API access, so make it as narrow as you can. Put the workload's complete SPIFFE ID in `subject_prefix`, as in this `match` block:

```json
{
  "match": {
    "subject_prefix": "spiffe://prod.example.com/k8s-nodegroup/ns/my-namespace/sa/my-service-account",
    "audience": "https://api.anthropic.com"
  }
}
```

Here the ID names the trust domain, node group, namespace and Kubernetes service account, following SWA's default Kubernetes template. Reserve `*` in `subject_prefix` for the case where part of the SPIFFE ID changes.